**Returning a partly transparent pixel from a backdrop shader**

To draw a soft light over a backdrop's `Svg` in the Desktop app's Code tab, a Claude Code mod's TypeScript shader returns pixels with an alpha below `1`. The red, green and blue channels must be scaled by that same alpha, so the return value is `vec4(color * alpha, alpha)` and not the unscaled color beside its alpha. This convention is called premultiplied color, and it applies to what a `picture` pass returns under the `Shader` element (Claude Code v2.1.326 or later).

```typescript
const alpha = 0.7 * light // light runs from 0 to 1
return vec4(color * alpha, alpha)
```